# Hints or priorities: steering model choice in MCP sampling

When a Model Context Protocol (MCP) server requests a completion through `sampling/createMessage`, its `ModelPreferences` offer two ways to steer the client. One is `hints`, an array of `ModelHint` objects that suggest model names. The other is a set of three numbers: `costPriority`, `speedPriority` and `intelligencePriority`. All four fields are optional and advisory. Both types are deprecated as of protocol version 2026-07-28 (SEP-2577) and remain in the specification for at least twelve months.

**You have a model or family in mind.** Use a hint, and pick its breadth deliberately, because clients SHOULD match `name` as a substring. A narrow hint such as `claude-3-5-sonnet` should match `claude-3-5-sonnet-20241022`. The shorter `sonnet` should also reach `claude-3-sonnet-20240229`, and `claude` should cover any Claude model.

**You have a first choice and fallbacks.** List several hints with the favorite at the front. The client MUST go through them in order, and the first match is the one taken.

**You care about a trade-off more than a name.** Use the numbers, since models differ in speed, capability and cost. For cost, latency and intelligence alike, 0 means the factor is not important and 1 means it is the most important.

**You care about both.** Send both kinds. The client SHOULD rank hints above the numbers, and it MAY turn to the numbers when a hint yields ambiguous matches.

**You need a specific provider.** A hint cannot guarantee that. The client MAY map the string to another provider's model or another model family that fills a similar niche, so `gemini-1.5-flash` could resolve to `claude-3-haiku-20240307`.